# Glossary for Claude Platform on AWS newcomers

**Claude Platform on AWS.** The Claude API, operated by Anthropic and accessed through an AWS account. It is served at `/v1/{endpoint}` with the request and response shapes of the first-party Claude API. Ported code changes its base URL, its authentication method and one header.

**`anthropic-workspace-id`.** The header that ported code adds on inference and resource requests.

**Workspace ID.** A string made of `wrkspc_` and an alphanumeric identifier. The AWS Console prompts you to create a workspace as soon as organization setup is complete. Afterward the ID is listed under **Workspaces** on the service page, and in the Claude Console.

**September 18, 2026, 00:00 UTC.** A workspace creation cutoff that affects where content lives. Anthropic processes and stores content such as prompts and outputs on AWS infrastructure, but for workspaces created before this moment it might do so outside AWS. Anthropic's data use policies describe the processing and storage of content and metadata.

**Claude Consumption Units.** The units in which AWS Marketplace bills usage, in place of prepaid credits. A company in the middle of a migration is billed separately for each organization, because the old one keeps its current billing.

**Spend limits.** Settings that remain in the Claude Console even though billing runs through AWS Marketplace.

**Admin and Developer.** The two choices on the AWS Console service page before you click **Sign in**. AWS then issues a JWT and redirects to `platform.claude.com`.

**Just-in-time provisioning.** The creation of your Claude Console user at first sign-in.

**Account managed by AWS.** The indicator at the bottom-left of the Claude Console sidebar. It marks a session scoped to the Claude Platform on AWS organization.